Changing which workspace or base URL an Anthropic profile uses is a matter for one file, and the cached token sits in another. The fields `workspace_id`, `base_url`, `organization_id`, and `authentication` belong to the non-secret `configs/<profile>.json`. The `access_token` that the Claude SDK caches, its `expires_at`, and (only for interactive sign-in) the `refresh_token` belong to the secret `credentials/<profile>.json`. Both paths are relative to the configuration directory.